Two places matter to a company waiting on Anthropic after applying from a software vendor's link. The inbox is one, since Anthropic sends the decision by email. Open items are in the other place: questions still to answer, steps to try again, and the time at which a decision is expected. Those appear on the application's page for the beta Enterprise Frontier Safeguards program in the Verification Portal, Anthropic's site for program applications.